Budget and response time should be weighed before separating the solving of a problem from its formatting on Claude Sonnet 5.5. In testing on tasks needing a few steps of working out, that separation did well on two measures, answer accuracy and JSON compliance, but came with very high cost and very high latency. The design in question is splitting the request in two, with one request for the answer and another for the JSON.